**Q: How do I word "stop doing that" rules for Claude Code in CLAUDE.md?**

State the prohibition outright and give the reason. CLAUDE.md is the context file Claude reads at the start of every session. The example in Claude Academy's AI-native SDLC playbook, written for an insurer's customer portal whose backend is `claims-api`, collects such rules under one heading:

```markdown
## Things Claude gets wrong
- Do not log request or response bodies in claims-api; they can hold PII.
- Do not bump dependency versions; the platform team owns them.
```

Each bullet begins with "Do not", names the action, and ends with a brief explanation. Logging bodies is ruled out because they can contain PII (personally identifiable information), and version bumps are ruled out because the platform team owns dependencies.